A buyer's deal team has been given access to a data room, the collection of documents shared about an acquisition target, and it holds several hundred contracts and statements. Sofia, the analyst assigned to it, has been logging terms by hand. Claude for Financial Services supports this due diligence work. Claude can process multiple documents in a single request and work through hundreds of data room documents to extract key commercial terms, financial metrics and risk factors. It can also identify material issues, create data extraction templates and organize findings for review. Sofia might ask for an extraction template first and then have Claude apply it to the contracts. She should keep in mind that large files or numerous documents may exceed Claude's input limit.